**I blocked the GitHub hosts at our Agent Proxy. Why might Claude still be able to do things on GitHub?**

A host block at the self-hosted Agent Proxy (public beta), whether made with Claude Tag bundle rules or with a request hook, doesn't take away all GitHub access. Claude Code sessions can retain some of it by way of Anthropic.

More can remain open on two kinds of runner: one that uses Anthropic-managed git, the git access that claude.ai sets up for a session, and one that registers directly with Anthropic instead of through the proxy. An example is calls to the built-in GitHub tools, which you can recognize by names beginning with `mcp__github__`. Check how each runner registers and whether it uses Anthropic-managed git before you trust the block.